**Code review: listing memory stores on Claude Platform on AWS**

A teammate ported a curl call for the beta List Memory Stores endpoint (`GET /v1/memory_stores`) to Claude Platform on AWS by changing only the host:

```bash
curl https://aws-external-anthropic.$AWS_REGION.api.aws/v1/memory_stores \
    -H 'anthropic-version: 2026-10-21' \
    -H 'anthropic-beta: agent-memory-2026-07-22' \
    -H "Authorization: Bearer $ANTHROPIC_API_KEY"
```

**Authentication.** The URL and the two Anthropic headers are right, but the bearer API key belongs to the request for `api.anthropic.com`. On Claude Platform on AWS, the documented call uses SigV4 signing with an access key pair and a session token.

**Workspace.** Of the endpoint's three optional headers, `anthropic-version`, `anthropic-beta` (an array of beta names) and `anthropic-workspace-id`, the draft sends two. The documented AWS request sends the third as well.

The revised call:

```bash
curl https://aws-external-anthropic.$AWS_REGION.api.aws/v1/memory_stores \
    -H 'anthropic-version: 2026-10-21' \
    -H 'anthropic-beta: agent-memory-2026-07-22' \
    --aws-sigv4 "aws:amz:$AWS_REGION:aws-external-anthropic" \
    --user "$AWS_ACCESS_KEY_ID:$AWS_SECRET_ACCESS_KEY" \
    -H "x-amz-security-token: $AWS_SESSION_TOKEN" \
    -H "anthropic-workspace-id: $ANTHROPIC_AWS_WORKSPACE_ID"
```

**Filtering.** The pull request also plans to fetch every store and discard those not created in March 2026. The endpoint can apply that filter itself through two optional date-time query parameters: `created_at[gte]` sets the earliest creation time and `created_at[lte]` sets the latest. Each bound includes its own instant, so an upper bound of `2026-04-01T00:00:00Z` would also return a store created at exactly that moment in April.